**Q: Opened a session in agent view and got a permission denied error, but I never touched any permissions. What happened?**

The Claude Code message looks like this:

```text
Couldn't start the background service: spawn background service: EACCES: permission denied, posix_spawn '/usr/local/lib/node_modules/@anthropic-ai/claude-code/bin/claude'
```

Claude Code was unable to run its own binary to start the background service, which hosts background sessions. On an npm installation, the usual explanation is that `npm install -g @anthropic-ai/claude-code` was replacing the binary right then. You may not have run it yourself, since the auto-updater can be responsible too. Starting a session with `/background` or `claude --bg` shows the same reason, but inside `Couldn't reach the background service (...)`.